Four dimensions have to appear explicitly in a liability cap finding: direct versus indirect/consequential damages, the cap base, the cap-carveout interaction, and the playbook position for each dimension. A one-line item saying "check liability cap against playbook" does not meet that standard, since the amount of a cap is regarded as its least important part. These instructions for Claude make up the liability cap decision procedure in vendor-agreement-review, a skill in the commercial-legal plugin of Anthropic's claude-for-legal repository on GitHub.